**Which type holds an MCP server's reported configuration?**

An application built on the Claude Agent SDK for TypeScript can call `mcpServerStatus()` to see how its MCP (Model Context Protocol) servers are configured. Because servers connect over different transports, the reported configuration can take five forms: `McpStdioServerConfig`, `McpSSEServerConfig`, `McpHttpServerConfig`, `McpSdkServerConfig` or `McpClaudeAIProxyServerConfig`. The union covering all five is named `McpServerStatusConfig`, and the status object carries it like this:

```typescript
// Field of McpServerStatus
config?: McpServerStatusConfig;
```